A developer has heard colleagues mention claude-mem and now does much of his work in Cowork. He wonders whether something along the same lines exists for that environment, and whether it was actually made for Cowork.

The Claude marketplace lists a plugin called Cowork Memory that speaks to both questions. Its listing describes the plugin's origin in one sentence: "Inspired by claude-mem, rebuilt natively for Cowork." By that account, claude-mem supplied the inspiration, and Cowork Memory is a rebuild made for Cowork itself. The plugin's stated purpose is persistent memory across Cowork sessions, and the listing says it automatically recalls past decisions, file changes, insights and errors. The developer can install it with the "Add to Claude" link on the plugin's marketplace page.